Claude Sonnet 5.6 is an Anthropic model on Claude Platform, identified by the model ID `claude-sonnet-5-6`. It offers the best combination of speed and intelligence for three kinds of well-scoped work: coding, agent, and enterprise workloads. The model follows Claude Sonnet 5.5, and several of its changes can break code written for that earlier version, so an upgrade calls for a review of the calling code.